A home-renovation planner streams replies that mix thinking, tool results and prose. After a model switch in mid-reply, its developer sees earlier non-text blocks in the transcript and wonders why the continuation ignores them.

The planner runs on server-side fallback, the Claude API beta (header `server-side-fallback-2026-07-01`) in which a fallback model takes over after a refusal. When that refusal comes partway through a stream, the fallback model picks up from the first model's `text` blocks alone. Blocks of other types remain in `content`, but the fallback model doesn't read them.

For debugging, the developer should treat the first model's text as the only part of its output that was carried over. A block's presence in `content` doesn't show that the second model saw it. One condition changes the picture: if the request enables Resumable Messages, different rules decide which blocks stay in `content`.